Before swapping out a hand-written history trimmer, the maintainer of a gardening-advice chatbot on Claude Sonnet 5 fills in the team's usual dependency sheet: release stage, model coverage, data handling.

The replacement under review is threshold compaction, where the API summarizes older context inside an ordinary request once a token threshold is reached. Its release stage is beta, and it covers select models, Claude Sonnet 5 among them. Messages API requests enable it with a `compact_20260112` edit in `context_management.edits` plus the `compact-2026-01-12` beta header.

Under data handling, the sheet gets two entries. The feature is eligible for zero data retention, with restrictions applying to Covered Models; server-side compaction results are returned and round-tripped statelessly through the API response. It is not HIPAA eligible. This handling applies to the `/v1/messages` endpoint used with `context_management`.